**Our Claude Code sessions run on a cloud provider. What setting freezes feature-flag defaults across upgrades?**

The version pin is that setting. Claude Code sessions that don't fetch feature flags from Anthropic, such as those on a cloud provider or those with telemetry turned off, use whatever flag defaults the installed version contains. Holding the version therefore holds the defaults. Pin developers to a tested release with `requiredMaximumVersion`, or use `DISABLE_UPDATES` if your organization distributes Claude Code through its own channel. Once you raise the pin, any default that the new release changed takes effect when developers upgrade, without an error. Read the release's changelog entry and test it against your LLM gateway before making that move.